# Five mistaken beliefs about leaving EFS customer-owned storage

Enterprise Frontier Safeguards (EFS) is in beta. With customer-owned storage, a bucket of yours appears in the Claude Console as a storage destination. A destination shows as **Draining** when a workspace once used it and none does now.

**"Draining means Anthropic is done with the bucket."** For an Amazon S3 bucket, Anthropic's use ends when you delete the storage destination.

**"We can reverse the delete if we change our minds."** There is no undo.

**"Any organization can delete a destination it has used."** On Claude Platform on AWS, a destination can't be deleted once a workspace has used it. On Claude Platform, an Amazon S3 destination can be deleted only when Anthropic's records show that the organization uses Claude for internal tools alone. If the delete isn't open to you, speak with your Anthropic account team before you remove Anthropic's access to the bucket.

**"Deleting the destination wipes the S3 bucket."** Every object stays where it was. Transcripts, Safety Cases and your team's responses may remain, and whoever has access to the bucket and its key can read them. The bucket needs to be emptied, along with earlier file versions, before anyone uses it as customer-owned storage again.

**"We can adjust expiry on our Google Cloud Storage bucket to clear it faster."** In a Google Cloud Storage bucket, the bucket's own lifecycle rules delete each object of Sealed Safety Data after it's 28 days old. Those rules must stay unchanged.